**Eligibility for a `predefined_agents` list**

`predefined_agents`, under either `subagents` or `workflows` in Claude Managed Agents (beta), can't include another agent that has `multiagent` set. An agent may, however, name itself in either list by writing `{"type": "self"}`. When the definition is read back, that entry appears as the agent's own `id` and `version`. The example uses the `multiagent_20261001` type, which isn't available on Amazon Bedrock.

```json
{
  "multiagent": {
    "type": "multiagent_20261001",
    "subagents": {
      "type": "enabled",
      "predefined_agents": [{ "type": "self" }]
    }
  }
}
```